`"0.1.0"` is the value a Claude Code plugin gets by default when its manifest, `plugin.json`, does not state a release number. An author who wants a different number writes it as a string in semantic versioning form, MAJOR.MINOR.PATCH, for instance `"2.1.0"`. According to the manifest reference in Anthropic's plugin-dev plugin, the field that holds this string is `version`.

```json
{
  "version": "2.1.0"
}
```